To spread its traffic, a ferry-booking assistant picks one of several API keys at random for each call to Claude, and the keys belong to different workspaces. Since the team began letting the server hold conversations, many follow-up messages fail with a 404.

The key shuffling is a known cause. Message threads, a beta Messages API feature (header `message-threads-2026-08-12`), are tied to their creator. A continue request from a different organization, workspace, user or service account than the one that created the thread returns `error.details.error_code: "thread_not_found"`, without saying why.

The assistant should choose a key when a passenger's chat begins and use that same API key and workspace for every request of the thread. On Claude Platform on AWS, the same IAM role or user has to be used throughout as well. Chats that already failed can be recovered by sending the app's full copy in a new create request.